**Self-check quiz: Claude API bash and text editor tools**

Both tools are Anthropic-defined and client-executed, meaning the application performs each `tool_use` request. Answer first, then read on.

**1. A handler reads `input["command"]` on its first line. Which valid bash input breaks it?**
`{"restart": true}`, which Claude can send in place of a command. Test for `restart` first, reset the shell session, and return a confirmation string.

**2. Who remembers the shell session between two requests?**
The application. The Claude API is stateless, so the developer's code maintains the shell session for bash and the filesystem for the text editor.

**3. May a declaration add an `input_schema` to narrow what Claude sends?**
No. The schema is built into the model and cannot be modified. Defining a custom tool named `"bash"` is no way around this, because it produces a user-defined tool without the built-in behavior.

**4. Is a long list of banned commands adequate protection?**
It is not. Commands are untrusted model output. Permit executables through an allowlist, and reject `&&`, `|`, `;`, `` ` `` and `$()`.

**5. How do Go and PHP declare the bash tool?**

```go
anthropic.ToolUnionParam{OfBashTool20250124: &anthropic.ToolBash20250124Param{}}
```

```php
tools: [new \Anthropic\Messages\ToolBash20250124()]
```

**6. A text editor `insert` arrives with `insert_line` set to 4, and another with `0`. Where does each `insert_text` go?**
The first goes after line 4. The second goes at the very beginning of the file.